A genealogy site assembles its prompt in whatever order the features were built: a random job ID, the user's latest question, their family tree, and finally the research guidelines. The team wants Claude to reuse as much as possible between requests.

For prompt caching in the Claude API, each input is first sorted into one of four stability classes:

| Class | Example here |
|---|---|
| Never changes | research guidelines |
| Changes per session | the user's family tree |
| Changes per turn | the latest question |
| Changes per request | the random job ID |

The rendered prompt should follow the table from top to bottom, with stable content physically ahead of volatile content. Caching is a prefix match, so any change invalidates everything after it. The site's current order is the reverse, and the ID spoils all that follows. Per-request values are best eliminated, or else placed at the very end.